**`ElicitResponse` and array values in SEP-1330**

`ElicitResponse` was among the things that SEP-1330, a Model Context Protocol (MCP) proposal created on 2025-08-11, set out to change. The proposal called for adding array as an `additionalProperty` type there. With arrays permitted, a user's selection of several enumerated values can be returned to the MCP server. The change accompanied the proposal's new multi-select enums, which are schemas where more than one value can be chosen. SEP-1330 is Final and historical, and the current MCP specification gives the authoritative requirements.